**Labeling a credential when you add it to a vault**

Two top-level fields let you describe a credential as you create it with the beta Claude API call `POST /v1/vaults/{vault_id}/credentials`, and neither is required. A name meant for people to read, 255 characters or fewer, goes in `display_name`. Your own tags, such as an owning team, go in a map of strings called `metadata`. That map is capped at 16 pairs; each key can run to 64 characters and each value to 512.